**Must I base64-encode a PDF myself before sending it to the Messages API with `ant`?**

No. Put an `@` file reference in the `data` field of a document block inside the structured `--message` value. The `ant` CLI reads the file, detects its type and encodes binary files as base64 automatically:

```bash
ant messages create \
  --model claude-opus-5-6 \
  --max-tokens 1024 \
  --message '{role: user, content: [
    {type: document, source: {type: base64, media_type: application/pdf, data: "@./scan.pdf"}},
    {type: text, text: "Extract the text from this scanned document."}
  ]}'
```

Keep the quotes around `"@./scan.pdf"`. The rest of the value uses the relaxed YAML-like syntax, so keys need no quotes. The message carries two content blocks: the PDF, followed by the text instruction.